An MCP connector call returns a useful link, and Claude Platform's web fetch tool then declines to open it. The reason is that output from server-side tools like the MCP connector, code execution and tool search is not an allowed origin for URLs. Links that exist solely in text Claude wrote, or solely in the system prompt, are treated the same way. For a system prompt link, the fix is to also place it in a user message, which URL validation accepts by default.